**What else the Expo plugin lists besides skills**

An engineering manager keeps an inventory of everything her team adds to Claude. A mobile developer has asked for a plugin that helps with React Native apps, and she wants her record to include any listed parts beyond the skills, especially anything that runs at a set moment.

The plugin is Expo, listed in the Claude marketplace at https://claude.com/marketplace/plugins/expo. Under "What's included", the listing first shows six skills, such as eas-update and eas-hosting, each marked as a paid EAS service. After them come two further entries. One is PostToolUse, which the listing describes as "Runs after a tool call". The other is UserPromptExpansion, which appears by name.

Her inventory entry for the Expo plugin should therefore record both names alongside the skills, with the note that PostToolUse runs after a tool call.